Players on a chess-coaching site sometimes never hear the engine's verdict, although the analysis is done. The logs show the pattern: after dropping an empty response from Claude, the code glued the outcome onto the earlier placeholder, producing "Analysis 9 is still running. Analysis 9: blunder on move 23."

The site uses async tools on the Claude Messages API, answering the slow call first with `status: "running"`. When a response is left out of `messages` and the call then finishes, the API does accept one block with the text of both the first running result and the final one. The trouble is the leftover wording. Text saying that the work is still running can lead Claude to call `wait`, the tool it uses when it has nothing to do until a result arrives, and not report the outcome. Replace the block with the final result alone, keeping the identifier:

```json
{ "type": "tool_result", "tool_use_id": "toolu_02", "content": "Analysis 9: blunder on move 23" }
```